**We're on an Enterprise plan and I'm an Owner. Is there any way to let only some roles use Claude Code cloud sessions or Remote Control, rather than everyone?**

Claude Code 2.1.310 added exactly that. Enterprise custom roles gained permissions for Claude Code cloud sessions and for Remote Control, so an Owner can control access to each of the two by role.

The admin settings changed in the same release. When you turn on Cloud sessions or Remote Control there, you are asked to confirm, and the confirmation lists the custom roles that hold that permission. That list lets you see which roles have the permission before you switch the feature on.